To tell a prospective client what comes after they have handed over their information, Anthropic's Claude for Financial Advisors plugin supplies a short document format. The prospect's name goes into the title, "What to Expect — [Prospect Name]", and a header line shows when the document was prepared and which advisor it comes from. This format is part of the plugin's prospect-intake skill, and the file that defines it is `skills/prospect-intake/templates/what-to-expect-template.md` in the GitHub repository anthropics/claude-for-financial-advisors.